Tomasz came back from a week's holiday, opened his laptop, and worried that his chat-watching agent would work through seven days of stale messages. He considered fetching everything and throwing away the old items himself.

MCP Events, the Beta extension of the Model Context Protocol for subscribing to upstream events, has bounded replay for this case. A client normally resumes with its stored cursor, the opaque position in the event stream that the server last gave it. When that cursor is stale, the client can pass `maxAgeMs` along with it to limit how far back the replay reaches.

With a suitable `maxAgeMs` value, a host that was offline for a week receives at most, for example, the last five minutes of events. Five minutes is only an illustration, and Tomasz chooses the window that suits his agent.